**Questions from a Claude Enterprise Owner setting up support contacts**

*I want our central IT team to be able to reach people at Anthropic. Where do I grant that?*

On the Claude Enterprise plan, the Support contacts setting decides who can open tickets with Anthropic's human support team. Additional users, such as a central IT team, get access when you designate them in a group through organization settings.

*The IT team doesn't have a group yet. Does that matter?*

Yes. The groups you plan to designate have to exist in organization settings before you configure support contacts, so set up the group first.

*Is an identity provider required for that?*

No. Syncing from your identity provider through SCIM is one way to get a group into organization settings, and creating it manually is the other.

*Once the group exists, what do I do?*

Go to the **Support contacts** section, toggle the feature on, and select the groups whose members should receive human support. Then check or uncheck **Always include Admins and Owners**, which controls whether your Admins and Owners can reach human support, and save your changes.

*Why would a change saved in the first week of June 2026 have shown as pending?*

The setting was scheduled to appear in organization settings on June 1, 2026, a week before it took effect. Anything configured between June 1 and June 8, 2026 had no effect on support routing during that window, and organization settings were to display a notice that changes were pending until the feature took effect.